Samira is building the asynchronous version of a login step in the Anthropic SDK for Python. The function that renews credentials blocks until it finishes, and she is tempted to call it directly from her coroutine.

`REVIEW.md` in anthropics/anthropic-sdk-python, in its repository-specific rules, has reviewers report that as Important. The rule covers three kinds of blocking call inside an `async def`: a subprocess call, a request-signing call and a credential-refresh call. Any of them is flagged when it runs outside one of two wrappers, which are `asyncify`, from `_utils`, and `anyio.to_thread.run_sync`.

Samira's renewal is a blocking credential-refresh call, so she runs it through `asyncify` or `anyio.to_thread.run_sync`. The same step applies if her `async def` later signs a request or runs a subprocess in a blocking way.